**`/rewind` with the sandbox on**

`/rewind`, the Claude Code command for rewinding messages and files, behaves differently when the sandbox is on. Claude Code 2.1.326 (November 16, 2026) changed it on macOS, Linux and WSL to leave some files untouched in that situation and to report those files as skipped. A rewind in a sandboxed session may therefore not cover every file.